The file named by `ANTHROPIC_IDENTITY_TOKEN_FILE` is read by the Anthropic SDK at every token exchange, not just once. When spiffe-helper maintains that file with a SPIFFE JWT-SVID (the workload's signed identity token), each exchange for Claude API access therefore uses whichever SVID was rotated in most recently. The resulting Anthropic access token is refreshed by the SDK automatically, ahead of its expiry.